"Standalone" describes a Claude Console organization with no parent organization above it. Such an organization stands outside any Claude Enterprise tenant, which is the structure made of one parent organization and its linked organizations. Its credential for the Compliance API is an Admin API key, passed in the `x-api-key` header on requests to `https://api.anthropic.com`. The Compliance API content endpoints serve Claude Enterprise data only.